A product manager is planning around an experimental Model Context Protocol (MCP) feature and has written in her roadmap that the top-tier SDKs will all support it in their next beta. A colleague whose service uses an SDK from a lower tier wonders whether his SDK will have a beta at all.

Neither can count on it. SEP-3398, the MCP process proposal accepted 2026-10-14, sets an SDK beta milestone 1.5 months before each specification release. That milestone covers the features that the MCP SDK tiering policy requires. It does not oblige Tier 1 SDKs to support experimental features or extensions. SDKs outside Tier 1 are encouraged to take part in the beta milestone, and they keep following the commitments of their existing tier. She should check each beta's release notes, which list available functionality and known gaps.